On Enterprise, an Owner isn't the only person who can attach an access bundle to a Slack channel, a workspace, or the organization in Claude Tag. Creating, editing, and attaching bundles, adjusting a workspace's or channel's instructions and default model, switching Claude Tag on or off for one channel, one workspace, or every channel, and choosing `Restrict` or `Channel only` for guests all fall to the Claude Tag admin role too. One duty has an added requirement: without Identity & Access set to `Can manage` on their custom role, a Claude Tag admin can't handle channel managers.